Marcus clicks to authorize his new Zoom chat app and gets an error at the moment Zoom should send him back to his own server.

The Zoom plugin's team-chat setup guide, part of the anthropics/knowledge-work-plugins repository, lists this as a common setup issue. An OAuth redirect error means the redirect URL, the callback address Zoom sends the user to after authorization, is not in the allow list. The OAuth allow lists hold the URLs Zoom accepts as valid redirects.

The fix is to add the full redirect URL to the OAuth allow lists, which are configured under OAuth Information on the **Basic Info** page. For local development, that address has this form:

```
http://YOUR_DEV_HOST:4000/auth/callback
```